**Admin and Billing members under the Linked billing cap rules**

Admin and Billing members of a customer's organization are bound by the same Linked billing spend cap rules as the person who links. Working in the Claude Console, they can't remove the monthly cap or set it above $50 USD for as long as the app is in testing, in review, or not approved. Going live doesn't lift a cap that was saved during testing. It remains until the customer raises or removes it. Linked billing belongs to Claude Platform OAuth, which is in beta.